# Pull request: move the cost exporter to `/v1/organizations/analytics/cost`

**Summary.** This change replaces calls to the legacy `/v1/organizations/cost_report` with the Usage and Cost Analytics API (beta). The same header change applies to callers of `/v1/organizations/usage_report/messages`.

**Unchanged.** The credential, the `anthropic-version` header, `starting_at` and `ending_at`, the `[]` suffix on array parameters, the pagination field names, and the token and cost field names.

**Changed.**

1. Every request now carries `anthropic-beta: analytics-usage-cost-2026-08-24`.
2. `bucket_width` becomes `time_bucket_width`, set explicitly to `1d`. The legacy default of `1d` is gone, and omitting the parameter would return whole-range totals. This cost endpoint also accepts `1h` and `1m` buckets and every filter.
3. `group_by[]=description` is removed, because cost rows no longer have a `description` string. Structured dimensions replace it: any of `model`, `cost_type`, `token_type`, `context_window`, `service_tier`, `inference_geo` and `speed`, and all seven fit in one request.
4. `service_tier` now holds the actual tier instead of only `standard` or `batch`. `amount` has six decimal places (`"123.450000"` instead of `"123.45"`), and `list_amount` is new.

```bash
curl --globoff "https://api.anthropic.com/v1/organizations/analytics/cost?\
starting_at=2026-09-01T00:00:00Z&\
ending_at=2026-09-08T00:00:00Z&\
time_bucket_width=1d&\
group_by[]=model&group_by[]=cost_type&group_by[]=token_type" \
  -H "anthropic-version: 2026-10-21" \
  -H "anthropic-beta: analytics-usage-cost-2026-08-24" \
  -H "x-api-key: $ANTHROPIC_API_KEY"
```

**Follow-up for the usage exporter.** Its `account_ids[]` and `service_account_ids[]` filters merge into `actor_ids[]`, which takes the same tagged IDs. Grouping by `account_id` or `service_account_id` becomes `group_by[]=actor` or `actor_type`, and the ID comes from `actor.user_id` or `actor.service_account_id`.